Two mechanisms divide the URL routing policy in the Zoom Virtual Agent iOS samples: one is delegate interception, and the other is message-handler command processing. A developer tracing how the samples route URLs has both to look at. This split is reported as an observed pattern by `ios-reference-map.md`, the iOS reference map of the Virtual Agent skill in the Zoom plugin, a partner-built Claude plugin in anthropics/knowledge-work-plugins.